**Q: Our team shares a Claude project, and I wanted to drop our repo into it so everybody gets the same context. The GitHub choice is greyed out, though. Is that a bug or a permissions problem on GitHub's side?**

It's neither. Claude's GitHub integration accepts repository content only in a private project, meaning one you haven't shared with other people. Because your team's project is shared, the **GitHub** option is dimmed, and it displays the text **Only accessible from private projects**. To work with the repository in a project, use one that you've kept to yourself, and add the files and folders to its project knowledge. You can also add the repository to a single conversation using **Add from GitHub**, once your GitHub account is connected to Claude.